Someone who wants to know whether ChatGPT, Perplexity, Claude and Gemini recommend a particular website can find a plugin for that question on the Claude marketplace. It pairs this AI visibility check with site audits, so one plugin covers both jobs. The listing sums it up as "AI visibility + site audits: see if ChatGPT, Perplexity, Claude & Gemini recommend a website." The plugin is called Website Auditor.